**Sort order** is a field on the seat tier form in Claude for government, found under **People > Tiers** in the organization admin portal. A seat tier sets the Claude models a user may access and how much the user may spend. The field gives the tier its place in the order in which tiers with a seat limit take new members, lowest number first.